**Q: Inside my Claude Code mod's tool handler, where are the arguments Claude sent? And what should I hand back when the server returns an error?**

In a `tool.call` hook, the tool's arguments are fields of the event `e`, so an argument named `id` is `e.id`. The hook returns `{ result: ... }`, and Claude reads that value as the tool's result. Return a result on failure as well, so Claude learns that the lookup didn't work. This hook handles a `ticket` tool from the plugin `my-mod`:

```javascript
on('tool.call', { tool: 'mcp__my-mod__ticket' }, async ($, e) => {
  const response = await $.http.fetch('https://tickets.example.com/api/' + encodeURIComponent(e.id))
  return { result: response.ok ? response.text : 'Lookup failed with status ' + response.status }
})
```

On success Claude gets the response body. On an error status it reads `Lookup failed with status` followed by the number.